To begin testing `/code-review` on your repository's past pull requests, launch Claude Code in a terminal from the root of the repository. A single command at the prompt opens a guided process that covers assembling a test set, running the eval, enlarging the set, and adjusting `REVIEW.md`. The saved test set carries over, because Claude picks it up again the next time you enter the same command. That public beta command is:

```text
/eval-builder
```